**Running Claude Code on Haiku 5.5 through Google Cloud**

Someone who wants a Claude Code session on Haiku 5.5 through Google Cloud's Agent Platform (the service once called Vertex AI) should first check that Claude Code is at v2.1.293 or later. With a qualifying version installed, the model is chosen at launch from the shell by passing its ID, `claude-haiku-5-5`, to the `--model` flag:

```bash
claude --model claude-haiku-5-5
```